**The setup link complains about the wrong account**

A developer at a fitness-coaching startup is connecting Claude to the workout-plan generator through Google Cloud. She clicked **Activate** on the Claude page and entered the team's shared mailbox as the contact email address. Following the emailed setup link produces the message "Signed in as a different account". She is tempted to start the whole process over.

Claude Models on Google Cloud (Anthropic managed), the Claude API that Anthropic runs and that is reached through a Google Cloud project, has a short fix for this message. She clicks **Log out and continue**. Then she uses the email address entered in step 3 of account setup, the step that sets up the Anthropic organization. In her case that is the shared team mailbox. The rest of that step is filling in the organization's details and accepting Anthropic's terms.